**I'm used to hopping into a session with `ant beta:sessions connect`. We just moved to Amazon Bedrock, so do I keep using the same command?**

Use the Bedrock version. In `ant`, the Claude Platform CLI, you attach to a session on Amazon Bedrock with `ant beta:bedrock:sessions connect` in place of `ant beta:sessions connect`.

Like the other `beta:bedrock:*` commands, it goes to `https://bedrock.{region}.amazonaws.com/anthropic`, so name your region first with `ANTHROPIC_BEDROCK_REGION` or `--bedrock-region`. If other credentials such as `ANTHROPIC_API_KEY` are in use, the command stops before sending anything and names them. The only exception is `--base-url` on the command line with credentials that are sent there.